Three labels sort product legal issues in the profile kept by Anthropic's Product Counsel plugin: "fine", "needs a real look" and "P0 blocker". They are defined for the user's particular company and anchored by examples, and they make up the profile's risk calibration. A separate marketing claims area holds house rules for AI-feature claims, the handling of superlatives, comparative claims framing and the posture on puffery versus substantiated claims. Both areas appear in the profile map that `/product-legal:customize`, in the anthropics/claude-for-legal repository, shows to the user.